In-house users of Anthropic's regulatory-legal plugin normally never see any matter handling, because `Enabled` under `## Matter workspaces` in the practice-level CLAUDE.md defaults to `✗` for them and practice-level context is used. With the setting enabled and no matter active, Claude asks: "Which matter is this for? Run `/regulatory-legal:matter-workspace switch <slug>` or say `practice-level`." This check is written into policy-diff, the claude-for-legal skill that compares a regulatory change with an indexed policy library.